**Q: I've always treated retries as free do-overs. When a paused Claude turn is continued and one of the calls gets sent again, the repeat isn't on the invoice, right?**

It is on the invoice if the API served it. Under Resumable Messages, a beta feature, a turn can span several requests, and the API bills each request of the turn that it serves. Retries are included in that rule.

Suppose a turn has an opening request, two resuming requests, and one retry of the second resuming request. If the API served all four, all four are billed. When you estimate or track what a turn costs, count served retries along with the other requests.